**Hiding native Zoom types from C#**

To hide native C++ types in a wrapper meant for C# WinForms code, the Zoom plugin's guide to the Zoom Video SDK on Windows stores them as untyped pointers:

```cpp
void* m_pVideoSDK;              // Hide native types
void* m_pSessionHandler;        // Native callback handler
```

The first pointer is for the SDK itself and the second is for the handler that receives native callbacks. Both are private members of the C++/CLI bridge between the app and the SDK, a class declared as `public ref class ZoomSDKManager`.